**Why is there a `message_delta` if `content_block_delta` already exists?**

I filter out `message_delta` events in my Claude API stream handler because I took them for a duplicate of the content deltas. Am I dropping anything?

**Answer:** Yes, the two events carry different things. `content_block_delta` holds incremental content for one block. `message_delta` holds message-level updates: the `stop_reason`, which says why generation ended, and usage information, which you can use to track token usage. A handler for raw events should keep it:

```python
for event in client.messages.create(
    model="claude-opus-5-6",
    max_tokens=64000,
    messages=[{"role": "user", "content": "Explain tides"}],
    stream=True,
):
    if event.type == "message_delta":
        print(event)
```

With the Python SDK's `client.messages.stream()` helper, usage is assembled for you, so read it from `stream.get_final_message()` instead of collecting it from events.